**I removed the spend cap on a vendor's app in our Claude Console, expecting it to become unlimited. It still seems capped. Why?**

Check whether your organization has a default spend cap. In Linked billing (beta on Claude Platform), removing an app's own cap makes the app fall back to your default cap. It becomes uncapped only when no default exists.

The default isn't shared out among apps. Each linked app without a cap of its own gets the whole amount, so a $100 default means $100 for that vendor's app and another $100 for any other app that lacks its own cap. You'll find the setting under **Default spend cap** on the Linked platforms page, where Admin and Billing members can edit it.